A site reliability engineer named Yuki has just deployed the server that will sign her colleagues in to Claude Code. The process shows as running, but she wants better evidence that it finished starting and accepted its configuration.

For Claude apps gateway, the self-hosted service between Claude Code and a model provider, the first verification step is fetching the discovery document, which lists its OAuth endpoints:

```bash
curl -s https://claude-gateway.internal.example.com/.well-known/oauth-authorization-server | jq
```

```json
{
  "issuer": "https://claude-gateway.internal.example.com",
  "device_authorization_endpoint": "…/oauth/device_authorization",
  "token_endpoint": "…/oauth/token",
  "grant_types_supported": ["urn:ietf:params:oauth:grant-type:device_code", "refresh_token"]
}
```

This response confirms that the gateway is up, the config is valid, and all boot checks passed. It also carries additional fields, such as `response_types_supported` and `scopes_supported`. If the request fails, boot didn't complete, and Yuki should read the gateway's stderr. In Windows PowerShell the command is `curl.exe`.